Marcus, new to a workplace-tools team, searches the project for the JSON that tells Claude about the room-finding tool so that he can edit it. He finds only a Python function.

The team uses the MCP Python SDK, which builds the tool definition that Claude reads from three parts of the function:

```python
@mcp.tool()
async def find_available_rooms(
    day: date, hour: int, people: int = 1
) -> dict[str, Any]:
    """Find rooms that are available for one hour and seat enough people."""
    ...
```

The function's name, `find_available_rooms`, becomes the tool's `name`. The docstring, the text in triple quotes, becomes the `description`. The inputs and their type hints become the `inputSchema`; a type hint, such as `int` in `hour: int`, says what kind of value an input takes. To change what Claude reads about the tool, Marcus edits the matching part of the function.